An auditing job that only inspects the credentials on a Claude Tag Bundle needs read access, while a job that adds or rotates them needs the right to make changes. The Claude Tag API expresses that split as two scopes on an Enterprise Admin API key: `read:claude_tag` for the first job and `write:claude_tag` for the second. Put the key in `ANTHROPIC_API_KEY`. Organizations outside Claude Enterprise can't use this API, which is still in beta under the header `experimental-claude-tag-2026-10-21`.